# Decision guide: which chat activity type answers your question?

The Claude Compliance API returns an organization's activity feed from GET `/v1/compliance/activities`, and the `activity_types[]` query parameter filters it by type. Several types concern a single chat and identify it with `claude_chat_id`. Choose by the question you are asking.

| Question | Activity type |
|---|---|
| Who opened this Claude.ai conversation? | `claude_chat_viewed` |
| Did the chat's name or model change? | `claude_chat_updated` |
| Were tag values added, changed or removed? | `claude_chat_tags_updated` |
| Did an attempt to delete the chat fail? | `claude_chat_deletion_failed` |

**Views.** Use `claude_chat_viewed` when you need the times a user viewed a Claude.ai chat conversation. It includes `claude_project_id` for the chat's project, if there is one; the field is optional and may be null.

**Metadata.** Use `claude_chat_updated` for changes to metadata such as name or model. Besides the chat ID, it has the same optional, nullable `claude_project_id` and an optional `acted_through` field that names software known to have made the update for the actor.

**Tags.** Use `claude_chat_tags_updated` for tag changes. It splits them into two optional arrays of tagged IDs. Keys whose value was set or changed appear in `set_claude_project_tag_key_ids`, and keys whose value was taken off the chat appear in `removed_claude_project_tag_key_ids`.

**Failed deletions.** Use `claude_chat_deletion_failed` when a request to delete a Claude.ai chat did not succeed. Its `claude_chat_id`, for example "claude_chat_01HX...", is the chat the deletion targeted. A completed deletion is a different type, `claude_chat_deleted`.

A request for failed deletions alone looks like this:

```
GET /v1/compliance/activities?activity_types[]=claude_chat_deletion_failed
```

Note that `activity_types[]` cannot be combined with `exclude_activity_types[]`.